**Editing a file by hand during a local Code tab session**

When Claude names a file in the chat of Claude Desktop's Code tab, clicking the path opens it. Making your own edit in a local session works for files within the session's working directory, with exceptions. Certain files, `.claude/settings.json` and `.mcp.json` among them, can be viewed but not changed, so edit those in a different app. The Code tab's place for these manual edits is the file pane.